**Reference: counting the tools in the Fastmail MCP server**

The Fastmail MCP server in the Claude marketplace provides 24 tools. Fastmail describes MCP as an open standard for how AI clients talk to external data and tools, and the tools are the named operations that this server offers. Grouping them by subject shows how the total is reached.

Seven tools relate to email. Two carry "read" in their names, `read_email` and `read_thread`, and the other five are `search_email`, `draft_email`, `archive_email`, `delete_email` and `list_folders`.

Calendars account for six. Five of them are named for events: `search_events`, `compose_event`, `create_event`, `rsvp_event` and `delete_event`. The sixth is `list_calendars`.

Notes have five tools of their own, which are `create_note`, `read_note`, `add_to_note`, `search_notes` and `delete_note`.

Contacts add another four tools, and two more sit outside these groups: `list_identities` and `set_memo`.

The arithmetic is 7 for email, 6 for calendars, 5 for notes, 4 for contacts and 2 others, which gives 24. Each of the four main groups includes at least one search tool and one delete tool.